**A new host connected once through Claude Desktop's built-in SSH client on Windows. Is it stuck there for good?**

Not if the cause was temporary. With `sshTransport`, the setting that chooses the client for SSH remote sessions, unset or `auto`, a host reached only with the built-in client normally stays on it. Three causes are temporary and don't keep a new host there:

- The configuration from the Enterprise Admin Console or a bootstrap server hasn't loaded yet at this launch.
- The app can't read its record of earlier connections.
- Windows won't start `ssh.exe`, or the program in `sshClientPath` gives no answer.

Search `ssh.log` in the logs directory for `this connection attempt uses` to find the reason.